Lightbringer, a patent and invention management plugin for Claude, supports writing new invention disclosures in the chat. An invention disclosure is a written description of an invention. Users draft it against the Lightbringer authoring template and validate it against the schema. They can also update the disclosure or submit it for review.